**A first smoke test of Claude in OpenAI-style Python**

Checking that Claude responds to an OpenAI-style Python call takes one system message and one user message. The script below reads a Developer API key from the `ANTHROPIC_API_KEY` environment variable, targets `https://api.anthropic.com/v1/`, and prints the content of the first choice returned by `claude-opus-5-6`.

```python
import os

from openai import OpenAI

client = OpenAI(
    api_key=os.environ.get("ANTHROPIC_API_KEY"),
    base_url="https://api.anthropic.com/v1/",
)

response = client.chat.completions.create(
    model="claude-opus-5-6",
    messages=[
        {"role": "system", "content": "You are a helpful assistant."},
        {"role": "user", "content": "Name three uses for a paper clip."},
    ],
)

print(response.choices[0].message.content)
```

This route, a Chat Completions call from the OpenAI Python SDK to the Claude API, runs on Anthropic's OpenAI SDK compatibility layer.